**A conversation between two engineers about hosting a research agent with Claude's memory tool**

Priya and Tomás are building an agent that collects notes over several sessions. They want the memory tool, which lets Claude store and read back files in a `/memories` directory that their application manages.

**Tomás:** Our company buys Claude through cloud vendors. I assumed the memory tool needed a direct Claude API integration.

**Priya:** It doesn't. The Claude API has it, and so do Amazon Bedrock, Amazon Bedrock (bedrock-runtime), Claude Platform on AWS, the two Google Cloud offerings and Microsoft Foundry. On each one it comes through the Messages API.

**Tomás:** One of our services is on bedrock-runtime. Is that a reduced version?

**Priya:** Not for this tool. Amazon Bedrock (bedrock-runtime) gets the terms that Amazon Bedrock and Claude Platform on AWS get: Messages API, available, all models.

**Tomás:** The analytics group uses Google Cloud, and I don't know whether their setup is the Google managed or the Anthropic managed kind.

**Priya:** For memory tool support the answer is the same in both cases. Claude Models on Google Cloud (Google managed) shows the tool as Available on the Messages API for all models, and Claude Models on Google Cloud (Anthropic managed) shows that too. Microsoft Foundry matches them.

**Tomás:** Then the model is the remaining variable. We run `claude-sonnet-5-5` now and may try `claude-opus-4-8`.

**Priya:** Either one can use it. The Messages API status is Available for every Claude model, so switching models doesn't cost us the tool. We still write the handler that executes the file operations, because the tool is client-side wherever the model is hosted.